**Code that fails at construction after moving to `anthropic` 1.x**

This snippet raises `TypeError` as soon as the Claude API client is built with version 1.x of the Python SDK:

```python
import httpx
from anthropic import Anthropic

client = Anthropic(http_client=httpx.Client())
```

The client object comes from the wrong library. Everything HTTP-related that is passed to the 1.x SDK, including `Client` or `AsyncClient` given as `http_client=`, `Limits`, `Timeout`, and transports such as `MockTransport`, `HTTPTransport` and `AsyncHTTPTransport`, has to be created from the maintained `httpx` fork, `httpx2`.